`app.sendMessage` delivers text from an MCP App to Claude, and that text should be phrased as a request that the user can read and agree to. The message should also be self-contained, holding everything Claude needs for the task. "Plan three dinners from this shopping list: milk, eggs, rice, and spinach." is an example of both qualities: a person can understand and approve it, and the items that Claude needs are written out in the message.